The Base44 connector for Claude starts a project from a description. Its listing in the claude.com marketplace says that a user describes what they want to build, and Base44, an AI-powered app builder, then generates a full-stack project for them. The listing names three parts that the generated project includes: data models, backend logic and a working UI (user interface).